A seller of corporate training programs wants to approach a bank with an offer that fits the abilities it is short of. She wonders whether the bank is growing and what kinds of people it is recruiting. The hiring and workforce data in Draup for Sales, Draup's account intelligence plugin in the Claude marketplace, speaks to that. According to the listing, it covers three things for an account: job postings, headcount trends, and the skills the account is hiring for. She can ask about the bank and get answers grounded in Draup's proprietary data. The headcount trend shows the direction of the workforce, while the postings and skills show what the bank is looking for in new hires.